Being founded within the last five years qualifies a startup to apply, and so does having been funded within the last two. Anthropic stated this rule on October 6, 2026 for Claude Startups, the program it runs for founders who build on Claude. By October 13, 2026, however, Anthropic reported a full cohort and was taking no new applications for the time being.